**Getting a CSV or table from a chat that uses linked accounts**

A .csv file, a .md file, an .html file or a table displayed in the conversation are all outputs Claude can provide while working with your linked accounts. Plain text formats and in-chat text stay available in these chats, whereas running code, publishing artifacts and making Excel, Word, PowerPoint or PDF files might not be possible. The feature in which Claude uses linked accounts this way is Personal Finance in Claude.